Before recommending training to her lab, a principal investigator in structural biology wants to know what ground it covers and in what order.

AI Fluency for Scientists (beta), on Claude Academy, has six sections. "Lay the groundwork" covers planning the collaboration and setting rules for what to share. "Give AI the context and goals it needs" makes context persist between sessions. "Build good habits for working with AI" teaches seven habits that apply to any AI tool and any task. "Learn to work agentically" shows how to hand over a whole workflow. "Find the edge of Claude's evolving capabilities" gives a first-hand sense of how far AI can go today. "Set benchmarks for the progress that matters to you" ends the course with a personal benchmark for judging new models.